**Q: An admin replaced our Claude Desktop deployment configuration. Can I recover the old config from the compliance log?**

No, the configuration content is not recorded. The Claude Desktop deployment configuration tells members' desktop apps which inference provider to use and which desktop policies apply. When an administrator creates or replaces it, the Compliance API's `GET /v1/compliance/activities` feed logs `claude_desktop_deployment_configuration_updated`. That event gives the resulting provider, status and version. It lists which endpoint settings changed, with the host names they pointed at before and after. It also says which settings that run or read something on members' machines changed, and which non-URL provider, project, account or client settings changed. You can learn what was touched, but you cannot rebuild the configuration from it.